`@claude approvals rerun` is a Claude Approvals comment command that evaluates a pull request's latest commit again. Classifiers, meaning Code Review and any custom classifiers that the policy uses, can run again and are billed. Someone with write access posts it in a new comment, alone on the first line:

```
@claude approvals rerun
```

A fork's pull request needs more care. Read the change first, then add the latest commit's full SHA after the command, and make the command with its SHA the only text in the comment.